**What does the Auth0 plugin in the Claude marketplace actually cover?**

Its listing in the Claude plugin marketplace, at claude.com/marketplace/plugins/auth0, describes it as "Essential Auth0 skills including quickstarts, migration from other providers, and Multi-Factor Authentication (MFA)." That description names three areas. The first is quickstarts for getting going with Auth0. The second is migration, which means moving to Auth0 from another provider. The third is Multi-Factor Authentication, abbreviated MFA. The listing introduces these three with the word "including", so it presents them as part of the plugin's skill set and does not call them a complete inventory.